**Lab exercise: sort project tag keys by what they accept (Python SDK)**

*Setting.* Project tags (beta) label claude.ai projects in a Claude Enterprise organization for usage and cost reports. A tag key is the category being reported on. Put an Enterprise Admin API key in the `ANTHROPIC_API_KEY` environment variable, install the latest Anthropic Python SDK, and run:

```python
import anthropic

client = anthropic.Anthropic()

for tag_key in client.beta.organization.apps.project_tag_keys.list():
    print(f"{tag_key.key}: {tag_key.id}")
```

The loop visits the organization's active tag keys, newest first. The underlying response has a `data` array and a `next_page` field, and it holds up to 20 tag keys unless you ask for more. One entry looks like this:

```json
{
  "type": "project_tag_key",
  "id": "tkey_011CApj74oBi3YEPAowfXi4W",
  "key": "cost_code",
  "allow_any_value": false,
  "created_at": "2026-11-06T18:02:00Z",
  "archived_at": null
}
```

*Task 1.* Can a project take `CC-9000` under this key if that code isn't on the key's list?

*Solution.* It can't yet. With `allow_any_value` at `false` (**Predefined values only** in claude.ai), only listed values are allowed. At `true` (**Any value**), any valid value would pass unless it were archived.

*Task 2.* Which field goes into the request that adds `CC-9000` to the list?

*Solution.* Use the `id`, `tkey_011CApj74oBi3YEPAowfXi4W`.

*Task 3.* Which field goes into the request that sets or removes the tag on a project?

*Solution.* Use the `key` name, `cost_code`. The two identifiers serve different requests, so a script that does both jobs should keep both.